# Code review: `x-mcp-header` annotations in an MCP tool schema

This review checks an MCP tool's `inputSchema` against SEP-2243 (created 2026-02-04, Final), which lets a server mark parameters with `x-mcp-header` so that Streamable HTTP clients mirror their values into `Mcp-Param-{name}` headers. The SEP is the design as accepted, so confirm details in the current MCP specification.

```json
{
  "type": "object",
  "properties": {
    "region": { "type": "string", "x-mcp-header": "Region" },
    "ratio": { "type": "number", "x-mcp-header": "Ratio" },
    "label": { "type": "string", "x-mcp-header": "" },
    "backup": {
      "type": "object",
      "properties": {
        "region": { "type": "string", "x-mcp-header": "region" }
      }
    }
  }
}
```

**`ratio`: remove the annotation.** Only the primitive types integer, string and boolean may carry `x-mcp-header`, and `number` is explicitly not permitted. If the field is redefined as an integer, its values MUST fall within JavaScript's safe range, −2^53+1 to 2^53−1.

**`label`: supply a name or drop the property.** An empty value is forbidden. The replacement MUST match the HTTP field-name token syntax (`1*tchar`, RFC 9110 Section 5.1) and MUST NOT contain control characters, including carriage return (`\r`) and line feed (`\n`).

**`backup.region`: the position is fine, but the name collides.** Annotations are allowed at any nesting depth, so a property inside `backup` may carry one. However, values MUST be unique without regard to case across the whole `inputSchema`, and `region` matches the top-level `Region`. Renaming it to `BackupRegion` resolves the clash.

**Top-level `region`: approved** once the nested duplicate is renamed. It is a string, and `Region` is a non-empty token with no control characters.